**Q: Our team has several Anthropic workspaces. For the Linear × Claude Managed Agents bridge, I assume I can register the Anthropic webhook in whichever one I have open in Console?**

No. The endpoint must be in the same workspace as the Anthropic credentials that the bridge uses. An endpoint only receives events for sessions in its own workspace, so a mismatch gives zero deliveries, silently.

With the right workspace selected, open Claude Console, go to **Manage → Webhooks**, and register `<url>/managed-agents/webhook`, where `<url>` is the bridge's public URL. Subscribe it to two events, `session.status_idled` and `session.status_terminated`. Then copy the `whsec_…` signing secret into `ANTHROPIC_WEBHOOK_SIGNING_KEY`. These steps come from the local setup checklist for the Linear bridge in anthropics/claude-quickstarts.